**Helping clients process MCP tool outputs**

To help clients understand and process what a Model Context Protocol (MCP) tool returns, a server's author can declare the shape of structured data and send that data in the response. The declaration is an `outputSchema`, to be defined wherever possible. The response side is `structuredContent`, a feature of the TypeScript SDK. Both recommendations appear under "Output Schema" in the mcp-builder skill from Anthropic's anthropics/skills repository on GitHub.